Every request from a taxi-dispatch helper has two parts: a long, unchanging set of zone rules, then a block with the current time and the driver's location. The developer marked the final block for reuse, assuming Claude would notice the identical rules before it. Reads stay at zero.

With Claude prompt caching, a breakpoint (a `cache_control` marker) belongs on the last block that stays identical across requests. Cache writes happen only at the breakpoint. Since the time-and-location block differs on each call, the prefix hash never matches. The lookback, which searches earlier in the prompt, does not help: it finds only entries that earlier requests wrote at their own breakpoints, never stable content merely sitting behind one.

The developer should place `"cache_control": {"type": "ephemeral"}` on the zone-rules block, the end of the static prefix, and leave timestamps, per-request context and the incoming message after it.